Approval checks happen one customer at a time. A platform on the Claude API that sent enrollment links to several of its customers (end customers), so that they could apply to Anthropic for zero data retention (ZDR), won't learn the outcomes by listing user profiles, because list results carry no approval status. Each end customer's profile has to be fetched by ID instead. In Python, the method for that is `client.user_profiles.retrieve`:

```python
client = anthropic.Anthropic()
profile = client.user_profiles.retrieve(profile_id)
print(profile.programs)
```